The `wrap-up` skill in anthropics/launch-your-agent makes its hygiene sweep, the cleanup pass over a Claude Managed Agent build, "quiet by default". Claude is told to fix silently what it can and to mention an item only if the founder must act or if it changes how they use the agent. The skill gives two examples of items that need the founder: a key that touched chat, which should be rotated, and a literal date that cannot be patched without their say-so. It also rules out "✅ all good" lists.